**`tags` vs `meta` on an eval row. Rule of thumb?**

If a reader needs it to make sense of the score, make it a tag; otherwise put it in `meta`. A `results.jsonl` row in the `/claude-api build-eval` layout identifies its case with `prompt_id` and the full `prompt` text. Its `tags` list is ordered: `tags[0]` is the primary grouping key and becomes the section header in the eval table, while later tags appear as chips beside the prompt in the eval and transcript views. `meta` is carried through but never rendered, which suits provenance IDs and raw annotator notes.

```json
{"prompt_id": "t17", "prompt": "Where is my order?",
 "tags": ["shipping", "easy"], "meta": {"annotator_note": "common phrasing"}}
```

Here the case is grouped under `shipping` and shows an `easy` chip.